# Tracing one request from the MCP tunnel proxy to an MCP server and back

Follow a tool call through a Claude Enterprise MCP tunnel whose route points at the host and port `docs-mcp.example.corp:8080`. The proxy is the tunnel component that hands requests to the server. On a research preview tunnel, this guidance holds only for release 3.0.0 or later.

**1. Headers are removed.** `Cookie`, `Forwarded`, `X-Forwarded-*`, `X-Real-IP`, and similar request headers don't survive the proxy. No replacement forwarding headers are added.

**2. `Host` names the internal address.** The server receives:

```
Host: docs-mcp.example.corp:8080
```

A server that keeps a list of allowed hosts and lacks this host and port refuses the header with status 421. Adding the value to that list clears the error.

**3. The server works out its public URL.** After steps 1 and 2, neither `Host` nor a forwarding header carries the tunnel hostname. A server that relies on either one needs the tunnel hostname set in its own configuration.

**4. The response returns untouched.** Whatever the server sends, the proxy relays without modification, and it logs `request completed` with the status. Suppose the connector URL ends in `/mcp` and the server redirects to `/mcp/`. The log then shows 301, 302, 307, or 308. Edit the connector URL so that it holds the final path, trailing slash included.

Both 421 and redirect statuses originate at the server, so the correction goes into the server's settings or the connector URL.